**Why processor versus controller is settled up front**

Every recommendation in a Data Processing Agreement review is inverted if the organization's role is misidentified. For that reason the role is the first thing to pin down, and Claude is instructed to ask whenever it is unclear. A customer sending its agreement makes the organization the processor and points to the playbook table titled "When we are the processor". Sending an agreement to a vendor, or reviewing the vendor's version, makes it the controller and points to "When we are the controller". These instructions belong to `dpa-review`, a skill in the privacy-legal plugin of Anthropic's claude-for-legal repository.